A help-desk trainer at an airline asks for printable examples of staff troubleshooting with Claude, complete with pasted screenshots and the model's reasoning. The developer who generates the PDFs finds a short text stand-in where each screenshot should be, and no reasoning at all.

This matches what Compliance API session transcripts contain. They hold three things only: user prompts, assistant responses and tool activity. Thinking blocks are omitted, and so are images and any other binary content. In transcripts of local sessions, which run on users' machines, a placeholder `text` block appears at the spot where binary content was left out.

The PDF generator should recognize those placeholder blocks and render them as "attachment omitted" instead of treating them as something that the user typed. The layout should also drop its planned reasoning panel, since neither local nor remote (cloud) transcripts include thinking blocks.